**Telling a running outcome evaluation from a stuck one**

After a `span.outcome_evaluation_start` event appears in a Claude Managed Agents session on Amazon Bedrock (beta), the verdict on the outcome's criteria does not arrive until `span.outcome_evaluation_end` closes the cycle. In that gap, an application may need to know whether the evaluation is still working or has stalled. The service answers this with heartbeat events sent periodically during the cycle, whose object type is `BetaManagedAgentsSpanOutcomeEvaluationOngoingEvent`.